**Q: Starting from a blank page. What will roadmap-update ask me?**

Expect three requests. For a new roadmap, the roadmap-update skill in Anthropic's Product Management plugin tells Claude to ask about the timeframe, which can be a quarter, a half or a year. It also has Claude ask which format you prefer: Now/Next/Later, quarterly columns, or OKR-aligned, where OKR stands for Objectives and Key Results and roadmap items are mapped directly to them. The third request is the list of initiatives to include. After gathering those, the workflow moves on to generating the roadmap summary.